**Writing a thin HTTP wrapper around upload, list and download of files for Claude Managed Agents. Which headers per call?**

Two headers are common to all three `/v1/files` requests: `x-api-key` and `anthropic-version: 2026-10-21`. The beta header shows up on just one.

- Upload, `POST /v1/files`: the two shared headers, with no beta header.
- Session-scoped listing, `GET /v1/files?scope_id=$SESSION_ID`: the two shared headers plus `anthropic-beta: managed-agents-2026-04-01`.
- Download, `GET /v1/files/$FILE_ID/content`: the two shared headers, again with no beta header.

In your wrapper, build a base set from the API key and version, and add `anthropic-beta: managed-agents-2026-04-01` in the function that lists a session's files by `scope_id`.